[GOAL] and [AUDIT] are the two tags that the plan brief of the math-proof plugin's siege skill defines for lines in its claims ledger. [GOAL] sits right after the status word on the line stating the headline goal:

```
PROVED: [GOAL] …
OPEN: [GOAL] …
```

[AUDIT] goes on a PROVED line recording that a separate verify query, a question sent to a worker to check a proof, examined a complete written proof chain. An [AUDIT] line names that query's locator (its result file stem, such as `round2_q3`) and cites the [GOAL] entry it certifies by number, as "entry N" or "#N".